**Q: Something's been nagging me. If srt-proxy decrypts TLS, there has to be some internal server handling the plaintext. Could another process on my machine connect to it?**

No, according to the security model of srt-proxy, the standalone proxy in Anthropic's Sandbox Runtime. The proxy accepts only on the socket the embedding host handed in, and TLS termination opens nothing else. A CONNECT tunnel's TLS runs inside the proxy's process, on the tunnel's own socket, and the decrypted connection goes to an HTTP server that never listens.

As a result, no other process on the host can connect to a tunnel or reach its decider (the separate process that approves requests), its credentials or its TLS state.